**What a developer needs before working on Anthropic's base GitHub Action**

Running GitHub Actions locally calls for Docker, and testing calls for an Anthropic API key. Alongside those two, a contributor needs the Bun runtime and the act tool from nektos/act, although act gets installed automatically by the project's test script. These four items are the prerequisites for contributing to Claude Code Base Action, the GitHub Action for running Claude Code in workflows. They appear in the file `base-action/CONTRIBUTING.md` of the anthropics/claude-code-action GitHub repository.